**Letting Xcode launch Claude Code with an MCP server under `disableSideloadFlags`**

An admin who has set `disableSideloadFlags` may still want an app such as Xcode to start Claude Code with a particular MCP (Model Context Protocol) server. Claude Code 2.1.359, dated January 5, 2027, made that possible for servers the admin lists. The managed setting that permits it is called `allowedMcpConfigFlagServers`.